**Q: MCP app widget renders blank. I import `App` from esm.sh. Why?**

The CDN import is the cause. The `build-mcp-app` skill (from the `mcp-server-dev` plugin) warns not to write `import { App } from "https://esm.sh/..."` in a widget. The iframe's Content Security Policy (CSP) blocks the transitive dependency fetches, so the widget comes up blank.

Inline the library instead. Put a `/*__EXT_APPS_BUNDLE__*/` placeholder in the widget HTML, have the server replace it at startup with the contents of `@modelcontextprotocol/ext-apps/app-with-deps`, and take the class from a global:

```html
<script type="module">
  /*__EXT_APPS_BUNDLE__*/
  const { App } = globalThis.ExtApps;
</script>
```

`App` is the class through which the widget talks to the host, the chat application that renders it.